**Looking at one session versus catching an agent that exceeds its grant**

*Two needs for Claude Managed Agents: sometimes I want to eyeball a single run, and separately I want to know if an agent ever does more than I allowed. Same tool for both?*

Each need has its own tool in Claude Managed Agents (beta). To see what an agent did in a session, open the session viewer in the Claude Console.

To detect behavior beyond what you granted the agent, run an offline review job that reads each session's events. That job is optional, and you run it yourself, separately from the sessions it reviews. It has Claude read the events, because long sessions hold too many for a person to get through.